"Summarize this ticket neatly" is the whole prompt behind a property management tool that condenses tenant maintenance requests with the Claude API. The summaries are accurate, but the unit number and urgency appear in different places each time, and sometimes a heading is absent.

The Claude Platform technique that fits is specifying the output format. Define precisely what the output should look like, using JSON, XML or a custom template, so that Claude follows every formatting element you require. The word "neatly" names none of those elements, while a template names all of them.

In XML, the developer could write:

```text
Structure the summary like this:

<request>
    <unit>Unit number</unit>
    <urgency>Urgency level</urgency>
    <problem>One-sentence description.</problem>
</request>
```

A JSON key list or a custom plain-text layout works as the format definition as well. For JSON that must follow a schema, structured outputs is the recommended feature instead.